**Annotated draft: telling customers about an app rename**

A company whose Linked billing app is live plans to rename it. Linked billing, part of the Claude Platform OAuth beta, lets a customer link an organization so that the app can bill Claude API requests to it. The company isn't on invoiced billing, which matters: with invoiced billing, no change starts a review. Each line of the customer notice carries the rule behind it.

> "The new name appears on Monday."

A change takes effect when the Claude Console saves it, so customers see the name before Anthropic finishes reviewing.

> "If you're already linked, you don't need to do anything."

Linked customers stay linked, and requests billed to them continue to work throughout the review.

> "Please don't unlink for now."

Until approval, a customer who unlinks can reconnect only through someone on the app's **Test users** list.

> "New links are paused."

Editing a live app's name, logo, homepage, or redirect URIs restricts new connections to test users until Anthropic approves. The notice promises no reopening date, because a rejection keeps the restriction in force.

> "Talk to us before adjusting your monthly spend cap."

While approval is pending, a cap change is governed by the rules for caps while testing. Those are the rules under which anyone linking to an app that isn't live must choose a monthly cap no higher than $50 USD.

*Internal only:* the follow-up notice is assigned to the person who saves the rename, since Anthropic usually emails the result of a live-app change to that person.